**Q: We run a Claude apps gateway, and Claude Desktop shows `no credential configured for provider "gateway"`. Which gateway config field do I put `inferenceCredentialKind` in?**

None, because the key can't be added in the gateway's configuration. A Claude apps gateway is a bootstrap server, a server that Claude Desktop on third-party (3P) gets its configuration from, and it sets the connection keys in its response itself. Earlier gateway versions send `inferenceGatewayAuthScheme: "sso"` in place of `inferenceCredentialKind: "interactive"`.

Either of two changes resolves the error:

- Upgrade the gateway to the current Claude Code version, then quit and reopen Claude Desktop.
- Update Claude Desktop to a version that reads `inferenceGatewayAuthScheme: "sso"`.

Copying the key into a managed profile won't help, since it has no effect when a bootstrap server supplies the configuration.